# A reading order for operators upgrading self-hosted Claude Managed Agents

Self-hosted Claude Managed Agents runs on Kubernetes or Docker Compose, and any deployment on a release earlier than 0.20.0 should upgrade. Intermediate releases don't have to be installed, but their changes still have to be read. Four stops cover the reading.

**1. The name of the archive that you installed from.** Each release ships as a `.tar.gz` file whose name contains the release number. That number sets how far to read in the next two stops.

**2. The "From" sections of Anthropic's upgrade guide.** These group the release-specific changes. Begin at the first one, "From 0.18.0", and continue until you have finished the one for your installed release. Two defaults apply unless an item says otherwise: make the change before the maintenance window, and make it only in the new release's files. The old release doesn't start when it's given a setting that it doesn't support.

**3. `CHANGELOG.md` in the new archive.** Read the entry of every release later than yours. Less common changes are recorded there, and so are security fixes that call for replacing keys. For the upgrade procedure itself, follow the upgrade guide in place of the changelog.

**4. Your own configuration.** Map each item to its location:

| Kind of item | Kubernetes | Docker Compose |
|---|---|---|
| Server setting | Under `server.config` in the server values file | `compose.config.yaml` |
| Item marked Kubernetes | Chart value, outside `server.config` | Not applicable |